Every column in a language school's new database table is marked NOT NULL, and the first import of teachers' Claude course records fails on row three.

Claude Academy enrollments from the Admin API use `null` deliberately, so these columns must allow it:

- `actor.email_address` is `null` when the member has no verified email address.
- `course_title`, the course's title in English, is `null` when the course isn't offered to your organization.
- `badge_issued_at` is `null` when the member doesn't have the course's badge.

A fourth field, `status.completed_at`, appears only on a `completed` status and is `null` when the completion date isn't known.

The developer can relax those columns and choose fallbacks for display: `actor.user_id` where the email address is missing, and `course_id` where the title is.